**Design note: safeguards around data retained for covered models**

*Scope.* Anthropic keeps the prompts and outputs of covered models (Mythos-class models and similarly capable future models that it designates) for 30 days, under a policy effective June 9, 2026. This note describes how that data is protected for organizations moving from zero data retention.

*Purpose.* Retention exists so that requests can be examined as a group. A Best-of-N jailbreak, in which hundreds of lightly altered versions of a prompt are sent in the hope that one succeeds, becomes visible only across multiple requests. State-sponsored espionage and data extortion campaigns likewise surface only when safeguards classifiers can view many requests together.

*Default access.* No Anthropic personnel can read retained conversations by default.

*Human review.* A person can see content only through a controlled access path, for example after automated trust and safety systems flag it for potential harm. A small set of approved reviewers are the only people who can perform these reviews.

*Logging.* Each instance of access is written to a tamper-proof log. Reviewers can neither suppress nor modify its entries.

*Lifetime.* Deletion happens automatically after 30 days. Data is kept longer only in rare cases, namely when the automated trust and safety systems have flagged it or when Anthropic is legally required to keep it.

*Customer options.* Eligible organizations may add customer-managed encryption keys and access transparency audit logs.

*Further reading.* The Anthropic Trust Center hosts a technical white paper covering the threat model for retained data and the associated privacy controls.